**Q: Which skills write the Quality Register in Claude for Manufacturing, and what's on it?**

Two skills write it: `ncr-writeup` and `root-cause-capa`. The Quality Register is the name of the plugin's Quality command-center page, which is a live dashboard kept in the user's Claude artifact store. It is fed by Chain 2 and by the quality half of Chain 5. The page carries open corrective actions, along with the NCR (the nonconformance write-up) and the 8D by reference. "By reference" means the page points to those records with their identifiers rather than uploading them.